Mei leads a small mobile backend team and has just been handed several machine-drafted troubleshooting guides. Some rest on a single past incident. She wonders what she is supposed to review and whether her approval makes the shaky parts look trustworthy.

Under the `oncall-setup` skill in Anthropic's oncall-kit repository, the Phase 1 (Mine) gate post opens with a header of self-checks. After it, Claude posts a summary table (class → incident count → confidence) and the draft files. A class is a failure class, a group of incidents named by symptom. Each draft is reviewable markdown, and Claude asks the human to correct, delete or confirm each class.

Mei's approval does not erase uncertainty. Low-confidence rows stay marked even after this gate, and only repeated confirmation in production removes the annotation.